**I was about to wrap my Claude API calls in my own retry loop, since I assumed the Ruby gem gives up on the first failure. Does it?**

For certain errors it already tries again. The default in the Anthropic Ruby SDK is up to two retries, so a request gets three attempts in total. These failures are retried:

- connection errors
- timeouts
- 408 Request Timeout
- 409 Conflict
- 429 Too Many Requests
- 5xx server errors

An `x-should-retry` response header, when present, takes priority over the status code. If two retries is the wrong number for your application, change the `max_retries` option on the client or on a single request.